Agreeing on targets, finding the biggest bottleneck and fixing that bottleneck with a single team are the three steps Anthropic proposes for organizations beginning to move toward an AI-native software development lifecycle (SDLC). A set of prerequisites comes before them. Louis Claxton, Reshmi Krishna and Bernard Park laid out this sequence on Claude.com on December 17, 2026, in an article titled "The path to an AI-native SDLC: where and how to start".